Lucia maintains a desktop app whose dialog gets cut off when the window is small. Her routine is to shrink the window by hand, capture an image, edit the stylesheet and repeat.

Computer use in the Claude Code CLI is made for work like this, which needs a graphical interface and would otherwise pull her out of the terminal. She can write "the modal is clipping on small windows," and Claude resizes the window, reproduces the bug, screenshots it, patches the CSS and verifies the fix. The same feature builds and validates native apps, such as a Swift menu bar app for macOS, and drives GUI-only tools: design tools, hardware control panels, the iOS Simulator and proprietary apps that offer no CLI or API. It requires macOS 14 or later and an interactive session, on Pro, Max or Ultra, or on Team or Enterprise in public beta.